**When does a workflow fit, and when does it stop fitting?**

*My single request to Claude isn't cutting it. How do I judge whether a fixed chain of requests is the right next move?*

Try listing the steps before any input arrives. If the task divides cleanly into fixed steps that you can write out in advance, choose a workflow, where your code sends each request in the order you set. Sorting a support ticket and then drafting the reply is that kind of task.

A workflow stops fitting when you can't produce that list ahead of time. Suppose a reply requires Claude to look up the customer's order, and the next thing to check depends on what the lookup turns up. The sequence isn't known in advance there, so fixed steps can't cover it.